A GitHub Actions workflow for an open-source charting library should ask Claude to triage new bug reports. The maintainer, asked for the address of the party that signs the workflow's tokens, is about to paste the repository's web address.

Workload Identity Federation needs a different value. The maintainer is registering a federation issuer (`fdis_...`), which tells Anthropic that JWTs signed by this OIDC provider may assert workload identity for the organization. The issuer URL must be the exact `iss` claim value in the provider's JWTs. For GitHub Actions it is:

```
https://token.actions.githubusercontent.com
```

An EKS cluster's value looks like `https://oidc.eks.us-west-2.amazonaws.com/id/EXAMPLE`. The typical practice is one issuer for each environment, so if the project later adds a production EKS cluster and a staging cluster, those two and GitHub Actions make three separate issuers.